**Q: A colleague says that if we let Claude search our wiki through a tool call, we lose citations, because the text has to be in the user's message up front. Is that right?**

No, citations remain available. The Claude API accepts `search_result` blocks, which carry text that your own code retrieved, inside a tool result as well as in a user message. A tool result is the content you send back after Claude calls one of your tools. When your wiki search tool finds matching passages, return them as `search_result` blocks within that tool result.

In the Anthropic Go SDK, a search result is described by `anthropic.SearchResultBlockParam`, with `Source`, `Title`, `Content` and `Citations` fields. Enable citations with `anthropic.CitationsConfigParam{Enabled: anthropic.Bool(true)}`. The cited text then comes back in the `Citations` field of each response `TextBlock`.